# Design note: choosing a sync target after standalone Claude Design

**Context.** Standalone Claude Design at claude.ai/design has closed. A React design system repository that synced there with Claude Code's `/design-sync` command now publishes to a Design System artifact on claude.ai. When Claude asks where to sync, there are two possible answers.

**Option A: the moved artifact.** Select the design system in the **Design systems** settings (claude.ai/settings/design-systems) and copy its artifact link. If another person owns it, have them make you an editor. Run `/design-sync` and reply with the link when Claude asks for a destination. This sync's changes to the artifact can't be undone, so keep a duplicate if the current files may be needed.

Size deserves attention here. A publish allows at most 4,080 files and 256 MiB in total. The estimate is up to two files for each component, and the first sync after a move adds the moved files to that count. When the total is too high, tell Claude which components to exclude and commit the resulting change to `.design-sync/config.json`. Claude Code versions before v2.1.334 can stop at about 1,000 files and should be updated.

**Option B: a new artifact.** Ask for a new Design System artifact at the same question. The cost is duplication: if the old design system has already moved, or moves later, one design system ends up with two artifacts.

A first artifact on a Team or Enterprise plan also depends on the organization. **Design systems** must be on under **Organization settings > Artifacts**, and on Enterprise it is off by default. Organizations with custom roles additionally require the **Design systems** capability. Both come from an Owner.

**Recommendation.** Option A avoids the second artifact and suits teams that can get the link and edit access.